# Questions and Answers: Does This Count as an Edit?

Preserved thinking on the Claude API applies a prefix check to each replayed `thinking` block: the conversation before the block must be the same as when it was produced. These questions cover borderline cases.

**My image URL is re-signed on every request. Is that an edit?**
Not if it still resolves to the same bytes, because bytes are compared and the URL string is not. Different bytes from those first fetched do break the check, reported as pattern `image_url_resigned` with kind `media_content_changed`.

**Can I convert that old URL block to base64 now?**
Changing an earlier block away from its `url` source is itself an edit. For content used across turns, start with base64 or a `file_id` on the first request.

**My reminder only mattered for one turn. May I delete it?**
No. Removing it on the next request, or inserting one into a past user turn, is reported as `reminder_stripped`, `history_block_stripped` or `block_inserted` (kinds `blocks_removed` / `blocks_inserted`).

**What replaces the deletion?**
Append a turn-scoped system message with `clear_at: "next_user_message"` after the tool results and keep all previous copies. That form needs a beta. Lacking it, add a text block following the `tool_result` blocks and never remove it.

**Should the reminder follow each tool result?**
On Claude Sonnet 5.5 it should not, whether it is the system message or the text block.

**Two requests show no diff and matching digests, yet thinking was dropped. What did I change?**
Nothing. A drop or 400 with no diagnosis pattern on such a pair is not a harness bug, and the request id should go to Anthropic.